Rewriting the instructions that Claude works from in Slack means editing a Bundle, the named set of access (connectors and repositories, for example) that Claude Tag uses in a channel or workspace. Claude Tag is Claude as a Slack teammate. Edits to a Bundle's instructions, repositories, plugins, credentials, or domains require `write:claude_tag` on the Enterprise Admin API key, as do attaching or detaching Bundles, changing settings, and setting up or removing channels. Viewing Bundles and Slack settings requires `read:claude_tag`.